An IT administrator at a logistics firm on a Claude Enterprise plan is filling in an internal inventory of which tools hold which employee details. One dispatcher has logged in to a scheduling app through his Claude account, and the administrator needs to write down what the app was handed.

The feature involved is signing in to other apps with Claude, which is in beta on Team and Enterprise plans. When a user signs in to an app this way, the app gets an ID, plus when and how that user last logged in to Claude. The user's name and email address are passed along only if the app asks for them. So the inventory entry lists the ID and the last-login details as received, with name and email added when the app requested them.